**The `env` option in the TypeScript and Python Agent SDKs**

The `env` option sets environment variables for the Claude Code subprocess that the Claude Agent SDK runs, and it behaves differently by language. In TypeScript, `env` replaces the subprocess environment, so spread `...process.env` to keep inherited variables. In Python, `env` is merged on top of the inherited environment. Both lines below set `CLAUDE_CODE_ENABLE_TODO_TOOLS`, which opts a session in to the task-tracking tools.

```typescript
env: { ...process.env, CLAUDE_CODE_ENABLE_TODO_TOOLS: "1" }
```

```python
env={"CLAUDE_CODE_ENABLE_TODO_TOOLS": "1"}
```